A written analysis of 4-6 pages, accompanied by Excel tabs, is the expected result of the valuation stage in Anthropic's initiating-coverage skill (equity-research plugin, GitHub repository anthropics/financial-services). The contents run from a discounted cash flow analysis with sensitivity tables, through comparable companies and, if applicable, precedent transactions, to a valuation football field and finally a price target with a recommendation. The repository presents such work as a draft for review by a qualified professional. The skill calls this stage Task 3, Valuation Analysis.